`CLAUDE.md` in the anthropic-sdk-typescript repository sets a rule for claims about how the API behaves. A statement such as "the API rejects X" has to be checked against the official API docs before a contributor writes it in a comment, an error message or a PR. The guide is explicit about what does not qualify: "A third-party page or a bug report isn't a source."